Network, write, and read access for sandboxed shell commands in Claude Code can each be changed by permission rules in your settings files. To allow or deny a domain, use a `WebFetch(domain:host)` rule, which is also the kind of allow rule Claude Code adds when you answer a network prompt with **Yes, and don't ask again**. To allow or deny writing to a path, use an `Edit(path)` rule. To deny reading a path, use a `Read(path)` deny rule. Claude Code can apply all three to commands in the Bash sandbox.